**A conversation on a new operator's first day**

*New operator:* I gave a session a repository on `gitlab.example.com`, and our self-hosted Claude Managed Agents server returned a `400` saying that the URL must be on `github.com`. Are we limited to GitHub?

*Colleague:* No. That `400` means the host isn't in `git.allowed_hostnames`, and its wording names `github.com` even when the setting lists other hosts. Until the setting exists, the server accepts no repositories at all.

*New operator:* Our instance listens on 8443.

*Colleague:* Then write `gitlab.example.com:8443`. A plain hostname allows port 443, and an entry with a port allows that one port.

*New operator:* The project path is `platform/tools/builder`.

*Colleague:* That one can't be used. A repository URL has one owner and one repository name, which rules out GitLab subgroups.

*New operator:* For the other projects, can I hand over an SSH deploy key?

*Colleague:* SSH isn't supported, and neither is Git LFS. The host has to accept a token as the password of HTTP Basic authentication, under the username `x-access-token`. Use each repository's current URL too, because the server refuses redirects, including the one for a renamed repository.

*New operator:* Once the host is listed, can the agent push?

*Colleague:* Not until `git.allowed_push_refs` lists branches. Without it, agents can't push.

*New operator:* And who shows up in the history?

*Colleague:* `Claude`, with the address `noreply@anthropic.com`. To change that, set `git.commit_author_name` and `git.commit_author_email` as a pair.